# The Code tab in Claude Desktop: instructions, remote tools and cloud files

A session in the Code tab of Claude Desktop depends on project instructions, on tools, and on a way to inspect its work. Three releases in September 2026 each extended one of these.

**Project instructions.** v2.2553.13 (2026-09-21) added support for `AGENTS.md`. The rule is conditional: Claude reads `AGENTS.md` for project instructions in a folder that contains no `CLAUDE.md`. At that release, the feature had not yet reached third-party deployments.

**Tools over SSH.** An SSH session works on a remote machine. On the new connection engine, which uses the computer's own OpenSSH and is the default on macOS and Linux, v2.7032.0 (2026-09-22) moved the MCP servers from the user's desktop settings to run under Claude Code on that remote machine. MCP servers supply tools to a session, and the result of the move was that those tools keep working while the app is closed. Two situations are flagged in the session's MCP list: a server that isn't installed on the remote host, and a server that the host already has its own copy of.

**Files in cloud sessions.** v2.2553.0 (2026-09-17) brought file viewing to cloud sessions, with three visible effects. A file link in the transcript opens inside the app. The Files pane can search the files that belong to the session. The Background tasks panel displays the output of background commands.